**Q: Checking before month-end: Meridian Connector for QuickBooks has dedicated tools for aged payables, aged receivables and the balance sheet, right?**

Right. The reporting tools of Meridian Connector for QuickBooks include one named for each of those three reports: `get_aged_payables`, `get_aged_receivables` and `get_balance_sheet`. The tool list also has `fetch_quickbooks_report`, whose name does not single out a particular report. Meridian Connector for QuickBooks is a plugin on the Claude marketplace, and its listing says that it lets Claude securely read from and write to QuickBooks Online. The same listing mentions a related reporting use, which is automatically filling in a firm-specific reporting template.